`type` is the top-level field that separates Inference hooks requests (Claude Enterprise only), which all reach one endpoint with the same headers and signature. The value `"tool_call"` marks a tool call frame, which lists Claude's tool calls and has the same top-level fields as the prompt frame. The value `"file"` marks a file frame from the beta file checks feature: it has a `file` object and lacks `messages` and `model`. In Python, with `frame` as the parsed body:

```python
if frame["type"] == "file":
    upload = frame["file"]  # no messages or model here
elif frame["type"] == "tool_call":
    latest = frame["messages"][-1]
```